`created_at` and `updated_at` are read-only String attributes of the `anthropic_rbac_role` data source in the Anthropic Terraform provider. Each holds an RFC 3339 datetime string. The value of `created_at` indicates when the RBAC (role-based access control) Role was created, and the value of `updated_at` indicates when that role was last updated. Neither can be set in a configuration.